`RefusalFallbackMiddleware` and `BetaFallbackState` share one namespace in the Anthropic PHP SDK: `Anthropic\Lib\Middleware`. Together they provide client-side refusal fallback, in which the SDK retries refused Claude `->beta->messages` calls on providers with no server-side support. The first class is given to the client under the `'middleware'` request option, and the second is created once for each conversation and passed as `'fallbackState'`.

```php
use Anthropic\Lib\Middleware\RefusalFallbackMiddleware;
use Anthropic\Lib\Middleware\BetaFallbackState;
```

On `MantleClient` and `Foundry\Client`, the developer writes the retry rather than relying on these classes.